An identity administrator at a retailer inherits a list of access groups in the company's Anthropic organization and needs to tell which ones came from the identity provider and which were created directly. The Anthropic Terraform provider (public beta) answers this through `source_type`, a read-only String attribute of the `anthropic_beta_rbac_group` resource that records how the RBAC (role-based access control) Group was created.

Only two values are available. The value `"direct"` marks a group created directly, for example in the organization's admin settings. The value `"scim"` marks a group provisioned by the identity provider. Any sorting logic he writes has just these two cases to cover. Since the attribute is read-only, he can inspect it on a group but can't assign it in a Terraform configuration.